The `/insights` command in Claude Code, which writes an HTML report on how you work, has a per-run cap: one run analyzes up to 200 sessions that it hasn't seen before. Very short sessions are skipped. Whenever sessions get left out, the report's header gives the number analyzed followed by the total in parentheses, for example `200 sessions (412 total)`.